Priya pays for Claude Pro and uses Claude Code with that account for weekend projects. At her job, her team builds on the Anthropic API. She wants to know whether one set of instructions covers both when it comes to asking Anthropic about personal data in the material its models learned from.

It does not. The Anthropic Privacy Center article "Privacy rights requests relating to Anthropic's training data" is about consumer products such as Claude Free, Pro and Max, and it also applies when accounts from those plans use Claude Code. Priya's personal subscription and her weekend Claude Code sessions fall under it. Commercial products such as Claude for Work and the Anthropic API are addressed in a separate article, so questions about her team's API use belong there.